**Reading the HTTP status from a Claude for Outlook error message**

The wording of a Claude for Outlook error points to the status that an `anthropic`-format gateway or Microsoft Foundry resource returned on refusing a model ID. A message naming a model that "isn't available in your organization's Claude setup. Ask your administrator to enable it." corresponds to 404. One opening with "Access denied.", possibly followed on a gateway by that gateway's own text, corresponds to 403. An opening of "Something went wrong with your request." corresponds to 400. Different wording appears for other statuses and for some gateway messages.